**Q: I'm new to the Claude Agent SDK and a little nervous about letting an agent loose on my project. Is there a way to have it tell me what it would do without doing any of it?**

Plan mode is built for that. It instructs the agent to create a detailed execution plan without performing any actions. The agent analyzes the requirements, proposes solutions and outlines the steps, but it doesn't modify files, execute commands or make changes. You turn it on by setting `permission_mode="plan"`.

One caveat comes from the Claude Cookbook's chief of staff agent notebook, published September 12, 2025: plan mode shone in Claude Code but wasn't yet fully adapted for headless (non-interactive) SDK applications.